Tracing one call among thousands is easier with its request ID. Someone who knows the Claude API might look for a `request-id` header, but calls made with an OpenAI SDK through the OpenAI SDK compatibility layer carry the value under another name. The Claude API request ID for those calls is in `x-request-id`, a header that the layer fully supports.